A newsletter builder sometimes tells its users that no draft was produced, yet the draft is there when they refresh a few seconds later. The app checks for files the instant its agent stops working.

This is a timing effect in Claude Managed Agents (beta). Files written to `/mnt/session/outputs/` are captured by the Files API, but there is a brief indexing lag of about 1-3 seconds between the `session.status_idle` event and those files appearing in `files.list`. A list call fired immediately on that event can come back empty even though the agent wrote its draft.

The remedy is to retry once or twice when the list is empty. In the TypeScript SDK, the app calls `client.beta.files.list` with `scope_id: session.id` and `betas: ["managed-agents-2026-04-01"]`, pauses briefly if it finds no outputs, and calls again before reporting a missing draft.